# Exercise with solutions: limits of the Claude Enterprise IP allowlist

The IP allowlist (beta) of a Claude Enterprise organization blocks users who connect to covered apps from unlisted addresses. Each problem below concerns something it doesn't end.

**Problem 1.** Dana starts a long task in a chat, then drops off the VPN. Does Claude stop at once?

*Solution.* Not necessarily. The task can continue for up to 24 hours, during which Dana can't open or control the chat from outside the list.

**Problem 2.** Dana stays off listed networks for two months. She has a scheduled task in Cowork and a Claude Code cloud scheduled task triggered by GitHub events. When do they lapse?

*Solution.* The block never makes them lapse. Cloud scheduled tasks, including those in the unified Claude experience, keep starting runs with no time limit, and Dana can't open or change them in the Claude apps while blocked.

**Problem 3.** Stop Dana's new runs without affecting colleagues.

*Solution.* Take away any custom roles that give her the scheduled tasks permission, or remove her from the organization.

**Problem 4.** Stop new runs for the whole membership.

*Solution.* An owner turns off **Scheduled tasks**, located in the **Remote sessions** section of the Capabilities settings page under **Organization settings** in claude.ai. Claude in Slack's scheduled tasks can keep running regardless.

**Problem 5.** Will an old Enterprise Admin API key age out under the allowlist?

*Solution.* No. Allowlisting restricts where a key works, never its lifetime, and an Enterprise Admin API key doesn't expire. Short key expiration and Workload Identity Federation, with its short-lived tokens, are the safer additions recommended for Claude Platform organizations.